Omar's Claude agent does two jobs while debugging an online store. It compares failure rates across many services, and it follows a trail through log files. He would like to keep bulky results away from Claude in both jobs and wonders whether programmatic tool calling, where Claude writes code that calls the tools and reads only the final result, covers both.

Claude writes that code before any tool runs, so one question decides the fit: could a rule for the results be written before seeing them? For the failure rates the answer is yes, because "keep the 3 services that fail most" is such a rule.

For the logs the answer is no. Each log tells Claude which log to search next, so Claude has to read every result, and programmatic tool calling is a weaker fit. Context editing (in beta) can clear those logs once Claude no longer needs them.